**A disk attached inside the project copy**

Aisha builds firmware and needed a disk image for testing, so she mounted it in a subfolder of the working copy where Claude Code was making changes. That copy is a worktree. Later, an operation on it fails, and the error contains `is mounted in the worktree`. A related wording, `has something mounted at`, points to the same situation.

Both phrases tell her that a disk or folder is mounted somewhere inside the worktree. The fix in Claude Code has two parts: unmount the disk or folder that sits inside the worktree, then try the operation again. Aisha finds her test image under the subfolder, unmounts it, and repeats her request. The same steps apply when the mounted item is a folder instead of a disk.